**`plugin_marketplaces` and `plugins` inputs**

The `plugin_marketplaces` and `plugins` inputs of the Claude Code GitHub Action install a plugin for a workflow run, so that a skill packaged in that plugin can be invoked. After installing it, pass the skill to `prompt` in namespaced form, `/plugin-name:skill-name`. In the example, both the plugin and its skill are called `code-review`.

```yaml
- uses: anthropics/claude-code-action@v1
  with:
    anthropic_api_key: ${{ secrets.ANTHROPIC_API_KEY }}
    plugin_marketplaces: "https://github.com/anthropics/claude-plugins-official.git"
    plugins: "code-review@claude-plugins-official"
    prompt: "/code-review:code-review --comment ${{ github.repository }}/pull/${{ github.event.pull_request.number }}"
```